**Could someone show a complete ServiceAccount YAML for GKE-to-Claude-API federation? I keep second-guessing the annotation key.**

The key is `iam.gke.io/gcp-service-account`, and its value is the address of the Google service account that the pods should act as. This manifest binds a Kubernetes service account called `inference-worker`, in the `prod` namespace, to a Google one:

```yaml
apiVersion: v1
kind: ServiceAccount
metadata:
  name: inference-worker
  namespace: prod
  annotations:
    iam.gke.io/gcp-service-account: inference-worker@my-project.iam.gserviceaccount.com
```

Substitute your own name, namespace and account address. The binding also depends on a cluster setting: GKE Workload Identity must be enabled on the cluster. With both in place, the GKE metadata server returns a Google-signed identity token, which the workload exchanges for a short-lived Claude API access token through Workload Identity Federation.